An engineering manager at a small education startup has been asked by her founders whether AI assistance speeds up real teams, and she wants numbers from a company in her own field. Anthropic's case study on Solvely.ai, which builds Claude-powered learning companions for students, gives two. First, Solvely increased its pair-coding productivity by 5x through advanced AI-assisted collaboration. Second, Solvely accelerated its research, product design, and creative brainstorming processes by up to 8x. The two figures cover different work: the 5x applies to pair coding, and the 8x applies to research, design, and brainstorming. The 8x is an upper bound, stated as "up to," so she should quote it that way when she reports back to her founders.